**Setting up the computer use reference implementation with Amazon Bedrock**

Anthropic's reference implementation for Claude's computer use, as taught in the Claude Academy course "Claude with Amazon Bedrock", has three prerequisites:

1. A Docker runtime installed on the system. Any one works, such as orbstack.dev.
2. An AWS profile configured locally, usually "default". Its name is in the AWS credentials file.
3. The reference implementation from the Anthropic quickstarts repository.

With these in place, a single `docker run` command starts the container.